Medium and Low are the two lower flag tiers, beneath High, in the estate-and-tax-brief skill of Anthropic's Claude for Financial Advisors plugin. A Medium flag is a titling mismatch that doesn't misdirect an asset outright but keeps the estate plan from functioning as intended, such as partial trust funding or a wrong account type. A Low flag is a missing beneficiary designation where a plan default or contingent structure still applies, or a minor documentation gap.